Sealed Safety Data is one of the three data categories in Enterprise Frontier Safeguards (EFS), which is in beta. It consists of prompts, responses, and model reasoning, all encrypted in Anthropic's format. EFS requires customer-owned storage for it, so it goes to a bucket in the customer's own cloud account. The customer's team can't read it, even though the customer owns the storage.